Client authentication for a Linked billing (beta) app rests on the client assertion, a short-lived JWT that the back end obtains from the developer's identity provider and sends to `auth.claude.com` as proof that the request is the app's. In the Claude Console, the app's **Client authentication** tab has an **Identity provider** selector for the issuer, for example AWS, Google Cloud, or Kubernetes. **Register a new issuer** adds another.